"Can't read .mcp.json" is a Claude Code error from commands that read the project's `.mcp.json`, such as `claude mcp add` or `claude mcp add-json` with `--scope project`, or `claude mcp remove`. It appears when the file in your current directory isn't a regular file or exceeds 2 MiB:

```text
Can't read .mcp.json: it isn't a regular file or is larger than 2097152 bytes. Fix or remove it, then run the command again.
```

Replace it with an ordinary JSON file in the project-scope format, or delete it, and rerun the command.